**Q: I have limited time for my Claude eval. Should I carefully hand-score a handful of examples or set up lots of automatically scored ones?**

Go for the larger, automatically graded set. Claude Academy's Introduction to Evals course gives two design rules that point this way. The first is to automate the grading: you will run the set again and again, so everyday grading has to work without a person. The second is to favor volume over polish: for the same effort, many cases (inputs with expected answers) graded automatically tell you more than a few graded carefully by hand.

Volume need not mean hundreds, since 20 to 50 simple cases is a great start. If a second model acts as an LLM judge, you still hand-grade a sample before trusting it.